**Rule of thumb for invoking a Claude app from an eval runner?**

Choose whichever method is closest to production while still being safe to run N times in a row, where N is however many runs the eval needs. Calling the app's real entry point directly, the same code that handles a live input, is one way to satisfy that. Two other options exist: hitting the real production API or endpoint with test or mock user IDs, and calling a thin test-mode wrapper that mocks only the dependencies that touch production. Weigh them on both conditions. An option that is realistic but sends a real email on every repetition fails the safety half, and reconstructing the Claude API call yourself fails the realism half.